The risk tier assessment used to vet enterprise Agent Skills rates just two of its seven indicators as Medium concern. Filesystem access scope covers paths outside the Skill directory, broad glob patterns and path traversal (`../`), any of which might access unintended data. Tool calls covers instructions that direct Claude to use bash, file operations or other tools, and the reviewer's job there is to review what operations are performed. The other five indicators are rated High.